**`tool_result` as the place for tool-produced images**

A `tool_result` block should carry the images that its tool produced. There, server-side context editing on the Claude API can clear them later. The client then has no need to strip them itself, which would cause `media_stripped`, a break in preserved thinking (the check that history before a replayed `thinking` block is unchanged). Among the fixes for that break, `file_id` has a narrow role: it is for bytes that would drift.